A freelance-design marketplace opens an agent session as soon as a visitor starts typing, then attaches the team identifier to the session's metadata a moment later with an update. That update began returning a `400` error after the company configured its self-hosted Claude Managed Agents server to forward that metadata key in order to get short-lived gateway tokens.

Forwarded session metadata can't change once a session exists. An update that adds, changes, or removes a forwarded key is rejected with `400`, and attaching the team identifier late counts as adding one. The marketplace has to determine the team first and include the key when it creates the session. The restriction applies to the metadata keys that the server forwards for gateway tokens.